`/seo-audit`, part of the Marketing plugin in Anthropic's GitHub repository anthropics/knowledge-work-plugins, flags two page-level weaknesses in its content gap analysis. Content freshness refers to pages that haven't been updated in 12+ months and may be losing rankings. Thin content refers to pages with insufficient depth to rank, described as under 300 words for informational queries and lacking substance.